**A green test does not overrule the reviewer**

Tests that pass may simply not check what a stronger reviewer model was checking, so a Claude coding executor is told not to treat its own passing self-test as proof against the advice. Grounds for adapting are narrower: a step that fails when tried, or primary evidence, such as a file's contents, that contradicts a specific claim. If retrieved data and the guidance conflict, the executor raises that in one more call rather than quietly changing course. These rules form the suggested advice-handling block for the beta advisor tool, `advisor_20260301`.